**Q: Minimal curl for listing projects via the Compliance API? Unsure which headers go on it.**

This call to the List projects endpoint, `GET /v1/compliance/apps/projects`, is the documented example:

```bash
curl https://api.anthropic.com/v1/compliance/apps/projects \
    -H 'anthropic-version: 2026-10-21' \
    -H "Authorization: Bearer $ANTHROPIC_COMPLIANCE_API_KEY"
```

It sends `anthropic-version` with the value `2026-10-21`, and it passes the key stored in the `ANTHROPIC_COMPLIANCE_API_KEY` environment variable as a bearer token in the `Authorization` header. The endpoint's listed headers are `anthropic-version`, a string, and `x-api-key`, an optional string that the example leaves out. All query parameters are optional, so this request uses the default `limit` of 20 and returns projects in ascending order of `created_at`.